In code review, a teammate on a museum audio-guide project flags a one-line script that lists agents. Agents are a beta feature, he notes, and nothing in the line opts in to the beta. He suspects that something is missing.

Nothing is. In the `ant` CLI for the Claude API, beta resources such as agents live under the `beta:` prefix, and commands there automatically send the appropriate `anthropic-beta` header for the resource. The `--debug` flag, which prints the request and response to stderr, confirms it:

```bash
ant --debug beta:agents list
```

```text
GET /v1/agents HTTP/1.1
Host: api.anthropic.com
Anthropic-Beta: managed-agents-2026-04-01
```

The value `managed-agents-2026-04-01` appears although the script never passed it. The `--beta <header>` flag exists only to override that default, for example to opt into a different schema version.